**Q: New CA is in place on our Claude Enterprise MCP tunnel after rerunning setup. Can I have the Owner revoke the old one now?**

Not yet. First confirm that the stored certificate authority (CA) signed the stored server certificate, before serving that certificate. On Docker Compose, run this from the deployment directory:

```bash
sudo openssl verify -no-CApath -no-CAstore -CAfile data/ca.crt data/tls.crt
```

On Helm, run `openssl verify` with the same options against `ca.crt` and `tls.crt` decoded from the `mcp-tunnel` Secret. Continue only if the check prints `OK`; otherwise, revoke nothing. Even after `OK`, revocation waits until the new certificate is served, the CA fingerprint has changed and a tool call test passes, because requests fail immediately on any install still using a revoked CA.